**Q: I write technical articles and spend half my time checking claims. Is it true the Parallel Search plugin for Claude can pull exact quotes out of API documentation, or is it only a search box?**

It's true, going by the plugin's Claude marketplace listing. Parallel Search is described there as a way to fact-check claims, find sources and extract quotes from API docs. The same listing says it can produce deep research reports with citations to original sources, which suits checking work. Research is one of the features that requires signing in to a Parallel account, while Search and Fetch work without one, subject to usage limits.